**Questions and answers about Claude Academy's "Claude on Google Cloud"**

*What subjects does this Vertex AI course span?*
It begins with Accessing Claude with the API, then pairs Prompt evaluation with Prompt engineering techniques. Tool use with Claude, Retrieval Augmented Generation and Features of Claude form the middle. Model Context Protocol and Agents and workflows are the last two topic modules, and a Final assessment closes the course.

*How many quizzes are there?*
Nine. Eight of them each end a topic module, and the ninth is the final assessment quiz. A completion badge is listed at the end of the course.

*Does the Retrieval Augmented Generation (RAG) module stop at embeddings?*
No. Text chunking strategies and text embeddings come early, followed by "The full RAG flow" and "Implementing the RAG flow". Four further lessons treat BM25 lexical search, a multi-index RAG pipeline, reranking results and contextual retrieval.

*Is the Model Context Protocol (MCP) module only about tools?*
It covers more. Besides "Defining tools with MCP", the module teaches how to define resources and access them, and how to define prompts and use them in the client. Clients appear in "MCP clients" and "Implementing a client", and "The server inspector" is a lesson of its own. An "MCP review" precedes the module's quiz.

*Where do RAG and MCP fall in the sequence?*
RAG is the fifth topic module and MCP is the seventh, with Features of Claude between them.